Claude can connect to a salesperson's calendar, email, and CRM. With access to all three, it can prepare the work that surrounds customer time in a sales week: preparation, follow-up, and reporting. It can also name the email thread or CRM record behind each point it makes. The links are made through connectors, which give Claude access to tools a team already uses, and Claude works in each tool through the user's own account.